**The BioRender Connector for Claude**

BioRender appears in the Claude marketplace as a connector, meaning an integration that a user adds to Claude so that Claude can work with an outside service. Its listing at claude.com/marketplace/plugins/biorender-connector summarizes it in one line: "Search the BioRender library, find your files, and generate new scientific figures directly from Claude."

That summary covers three kinds of work. The first is searching BioRender's library, which holds scientific templates. The second is locating the user's own files. The third is producing something new: the connector generates custom figures with AI. The listing describes these generated figures as first drafts, so they are presented as a starting point for further work.

Two details explain how this work is divided between Claude and BioRender. Results and previews are displayed inside the Claude conversation, so a user sees what a search returned or what a generated figure looks like in the same place where the request was made. Every item also carries a link back to BioRender. Following that link opens the item in BioRender, where the user can keep editing it.

Searching, finding files and drafting therefore begin in Claude, while continued editing of a template, file or draft figure takes place in BioRender itself.